Unify, a prospecting plugin for Claude, searches 1.1B+ people and 65M+ companies, according to its listing in the Claude marketplace. The listing says that this search spans 40+ data providers. These figures describe the pool that a user draws on when asking Claude to find prospects through Unify, before enriching those contacts and sequencing them in the same chat.